# Interview practice: client authentication and keys in signing in with Claude

These prompts come with model answers for an engineer who will own a sign-in with Claude integration.

*"What does a public client send to authenticate?"*
A public client is the type that has no client assertion to send. From the client authentication parameters it supplies `client_id` alone. It may use a standard authorization request (parameters in the query string) or a pushed one (parameters in a request body).

*"What does the token endpoint support?"*
The `token_endpoint` is `https://auth.claude.com/v1/oauth/token`. The discovery document lists three authentication methods for it: `none`, `client_secret_post`, and `private_key_jwt`. The signing algorithms for that authentication are `ES256`, `ES384`, `ES512`, `ML-DSA-44`, `ML-DSA-65`, `ML-DSA-87`, `PS256`, `PS384`, `PS512`, `RS256`, `RS384`, and `RS512`.

*"Where do the signing keys come from?"*
They come from the discovery document's `jwks_uri`, whose value is `https://identity.anthropic.com/users/jwks.json`. The app fetches them from there instead of embedding them in code. The same document gives the `issuer` as `https://identity.anthropic.com/users`.

*"Two sets of rules disagree. Which one applies?"*
The general OAuth endpoints and parameters reference holds what sign-in shares with Linked billing, such as client authentication, endpoints, lifetimes, token requests, and redirect URI rules, along with Linked billing's own scopes. For a sign-in request, the sign-in rules win any conflict, and that includes the refresh rules.

*"What risk would you raise with stakeholders?"*
The feature is a Beta Service: prerelease software under our agreement with Anthropic, such as the Commercial Terms of Service, plus the Service Specific Terms. Endpoints, parameters, and behavior can change during the beta, and it might not suit production use.